A pull request on a genealogy letter-transcription project changes a single file: the manifest now asks for `anthropic>=1,<2`. The reviewer notices that the file recording exact resolved versions was not touched and holds the merge.

The reviewer has a point. After the requirement for the `anthropic` Python SDK moves to 1.x, the lockfile has to be regenerated, and the tool for that is the one the project already manages it with:

```
uv lock        # uv projects
poetry lock    # Poetry projects
pip-compile    # compiled requirements files
pipenv lock    # Pipenv projects
```

Only the matching command is run. This repository contains `poetry.lock`, so the author runs `poetry lock` and commits the result with the manifest edit. A contributor who cannot run the tool should pass the exact command on to whoever can.